**First line of a Foundry integration in PHP**

A developer adding Claude on Microsoft Foundry to a PHP application begins by obtaining a client object. The plain `new Client()` seen in Claude API examples is not the pattern for this platform. The Anthropic PHP SDK gives Foundry a dedicated class and creates it through a static method whose name refers to credentials. That class is `Anthropic\Foundry\Client`, and the method is `::withCredentials()`.